**Glossary: result fields of the Claude code execution tool**

The code execution tool in the Claude API gives Claude two sub-tools: `bash_code_execution` runs shell commands, and `text_editor_code_execution` views, creates and edits files. The fields below are grouped by the result type that carries them.

**`bash_code_execution_result`** (a shell command)

- `return_code`: the verdict on the command. A value of 0 reports success, and any other number reports failure.
- `stdout`: what a successful run printed.
- `stderr`: error messages when execution fails.
- `content`: a list with one entry per file that the command left in `$OUTPUT_DIR`, the empty directory that each Bash call receives. Only files at its top level are captured.
- `file_id`: found inside each `content` entry, and used with the Files API to retrieve that file.

**`text_editor_code_execution_view_result`** (a file was read)

- `file_type`: the kind of file, such as `"text"`.
- `content`: in a text view, the file's text. The name matches the Bash field, but this one is not a list of captured files.
- `num_lines`, `start_line`, `total_lines`: the line information for the view.

**`text_editor_code_execution_create_result`** (a file was written)

- `is_file_update`: tells whether the file already existed. A brand-new file yields `false`.

**`text_editor_code_execution_str_replace_result`** (a file was edited)

- `old_start`, `old_lines`: position and line count on the old side of the change.
- `new_start`, `new_lines`: the same pair for the new side.
- `lines`: the change in diff format, for example `["-  \"debug\": true", "+  \"debug\": false"]`.

Because `content` has different meanings in different results, a parser should read the result's `type` before interpreting that field.